**Avoiding reprocessing of earlier turns in a tutoring dialogue**

Each new turn of a tutoring session resends the system prompt and everything said so far. To reuse that material, mark the end of the newest user message on every turn, and mark the system prompt too, so the next request adds it back if it was evicted after more than 5 minutes unused. Earlier turns are not marked again. These markers are explicit `cache_control` breakpoints in Claude prompt caching, as in this Messages API body:

```json
{
  "model": "claude-opus-5-6",
  "max_tokens": 1024,
  "system": [
    { "type": "text", "text": "...long system prompt", "cache_control": { "type": "ephemeral" } }
  ],
  "messages": [
    { "role": "user", "content": [{ "type": "text", "text": "What is a planet?" }] },
    { "role": "assistant", "content": "A planet is..." },
    {
      "role": "user",
      "content": [
        { "type": "text", "text": "Which one is closest to the Sun?", "cache_control": { "type": "ephemeral" } }
      ]
    }
  ]
}
```